For a design review, an engineer at a concert-ticketing company writes that Anthropic compared two small models "with identical settings" and that her seat-exchange agent can expect the same gap however it is configured.

That line needs correcting. Anthropic's October 2026 comparison of Claude Haiku 5.5 and Claude Haiku 4.5 on Claude Managed Agents shows each model as served, not at equal settings. Anthropic set Claude Haiku 5.5's effort, a control that trades cost for intelligence, to `medium`. It sent neither model a thinking setting or an output limit, so thinking was left to Claude Managed Agents' own settings for each model.

The two models then behaved differently: Claude Haiku 5.5 used thinking in 59% of requests, and Claude Haiku 4.5 in 22%. To come closest to the tested setup, she would use `medium` effort on Claude Haiku 5.5 and send no thinking setting or output limit.